Lena, a contracts manager at a hotel group, wants Claude to screen a stack of confidentiality agreements today. At her company the IT administrator manages what can be added, and the legal add-on she heard about isn't available to her yet. She assumes she has to file a ticket and wait.

She doesn't. For NDA triage in Claude Cowork, the Commercial Legal plugin is optional. It offers a `/review` skill as a ready-made starting point, but if an admin manages plugins and it isn't available yet, Lena can skip that step. The triage prompt works without it. She puts her NDA playbook and standard mutual template in a working folder, then asks Claude to mark whether the NDA meets each playbook criterion, clear it for signature if everything passes, and otherwise list only the exceptions with a one-line reason each.